**I'm new to Zoom's Meeting SDK and building for macOS. What happens, in what order, from launch to quit?**

The Zoom plugin in Anthropic's knowledge-work-plugins repository answers this in its macOS Lifecycle Workflow reference, which gives a core sequence of six steps:

1. App startup and SDK initialization.
2. SDK auth callback success.
3. Join/start flow selection.
4. Meeting controller registration and in-meeting feature activation.
5. Leave/end handling.
6. SDK cleanup and process teardown.

Read as a whole, the first two steps get the SDK running and authenticated. The third chooses between joining a meeting and starting one, and the fourth registers the meeting controllers and turns on the features used during the meeting. The last two cover getting out: first leaving or ending the meeting, then cleaning up the SDK and shutting the process down.